**Automatic caching and one-hour cache lifetimes from Python**

Automatic caching reached Anthropic's Python SDK on 2026-02-19 under the name top-level cache control, and the release that carried it was 0.83.0. A cache lifetime of one hour had been generally available for about six months by then. That option, the 1 hour TTL (time to live) cache control, became generally available on 2025-08-13 in release 0.64.0 of the library.